A staff scientist has two pieces of writing due on Friday. One is a paper draft full of equations that he wants to see typeset as he edits. The other is an update for the lab head on the past few weeks, which he would otherwise rebuild from memory.

Anthropic's product guide lists both under the "Polish and publish" stage of Claude Science. For the paper, Claude Science supports manuscript drafting and editing with live LaTeX and Markdown rendering. These are two markup formats, and the text displays in formatted form as it is edited.

For the update, Claude Science synthesizes progress reports and PI briefings, where PI means principal investigator, the head of the lab. The guide names two inputs for these: session history and lab notes.